# How to add a remote MCP server to Claude safely

A remote MCP (Model Context Protocol) server is hosted on the internet and exposes tools, prompts and resources that Claude can use on your behalf. In Claude Desktop or Claude in a browser, you attach one by adding a Custom Connector, the bridge between Claude and the server.

1. **Find a candidate.** The MCP Registry at https://registry.modelcontextprotocol.io/ lets you browse the servers that have been published to it.
2. **Check the server first.** Always verify that a remote MCP server is authentic before you connect, and connect only to servers that come from trusted sources. The server's URL should be provided by its developer or administrator.
3. **Add the connector.** Open Settings, click "Connectors" in the sidebar, click "Add" at the top right and choose "Add custom connector". Enter the complete URL, including `https://` and any path components, then click "Add".
4. **Read what the server asks for.** Most remote MCP servers require authentication, commonly through OAuth, API keys or a username and password. Review the permissions requested at this stage, and be cautious about granting access to sensitive data or systems.
5. **Limit the tools.** Return to the Connectors settings and click the connected server to enable or disable specific tools.
6. **Put the connection to work.** With the connection established, the server's tools can be used in your Claude conversations to automate tasks, access external data or integrate with workflows that you already have.

To practice these steps, use the example server URL:

```text
https://example-server.modelcontextprotocol.io/mcp
```